`ant apply .` performs the one-time setup for the claude-quickstarts Cloudflare Containers demo. Run it from `managed-agents/self-hosted-sandboxes/webhook-demo/`. It reads the agent from `agents/webhook-demo.md` and the environment from `environments/webhook-demo.yaml`, shows the plan, creates both once approved, and records their IDs in `claude-lock.json`.

```sh
ant apply .
jq -r '.resources["./environments/webhook-demo.yaml"].id' claude-lock.json
```

The second line prints the `env_...` ID. Afterwards, mint a key for that environment in the Console under Environments -> the environment -> Keys. The five webhook-started providers share this directory, so the command is run once.